**Q: After a support call ends at SK Telecom, which chores does Claude take on, and does anyone check the output?**

SK Telecom's Claude-powered solution for this stage is called Post-Call Processing. According to Anthropic's case study, it automates routine post-call work, including summarization, topic classification, to-do list generation, and sentiment analysis. People do remain involved: the solution maintains human oversight of the results, and the case study describes it as streamlining the workflow while ensuring quality. Response quality in post-call processing was reported at approximately 89% of that of human agents. SK Telecom deployed it alongside In-Call Assist, which gives agents real-time document search and answers.